**Questions from a professional new to AI disclosure**

*What is an AI diligence statement, and where does the idea belong?*
It is an open acknowledgment of AI's role in your work, joined to your commitment to take responsibility for the final output. Writing these statements and accepting full responsibility for AI's outputs is a key component of AI Fluency, the Anthropic effort to help professionals build practical, responsible ways of working with AI.

*Will readers think less of my work if I include one?*
In most cases the effect is the opposite. A specific statement demonstrates care about process, shows that you verified the output, and conveys enough confidence in the result to describe how it came about. What damages trust is disclosure that is vague or absent, above all when the AI's involvement comes to light afterward.

*My employer has no rule about disclosing AI use. Should I hold off?*
The absence of a policy is a good reason to begin now. You establish your own standard of transparency, and your practice can inform the organization's policy when it arrives. Tell your manager or team what you are doing. People who adopt the habit early often shape the norms that others later follow.

*Must I vouch for every single thing I produce with AI?*
You decide whether you stand behind a given piece. The statement can signal how others should approach it, as in: "I asked Claude to summarize this article. Here's the summary; read it with discernment." That option gives you flexibility over the level of review each AI task receives.